**Post-incident review: fewer cache hits after a one-line change**

**Summary.** A tutoring service running `claude-opus-5-6` through the Claude API got less benefit from prompt caching after a release that touched its context editing settings. Context editing is a beta feature enabled by the header `context-management-2025-06-27`.

**The change.** An engineer added this entry to the `edits` list in `context_management`, expecting it only to make the existing behavior explicit:

```python
{"type": "clear_thinking_20251015"}
```

**Why the behavior shifted.** Before the release, requests carried no thinking block clearing strategy, so the per-model default governed. For Claude Opus 4.5 and later, that default retains all prior thinking. The default applies only while the strategy is absent from the request. Once `clear_thinking_20251015` is listed with no `keep`, every model gets `{type: "thinking_turns", value: 1}`, whatever its own default would have been.

**Why caching suffered.** Thinking blocks that remain in context preserve the prompt cache, which allows cache hits and lowers input token costs. Removing them invalidates the cache at the point where the clearing happens.

**Options considered.** The strategy's single option, `keep`, states how many recent assistant turns retain their thinking. It takes a `thinking_turns` object whose value is above 0, or the string `"all"`. Lower numbers free more of the context window at the expense of cache performance.

**Resolution.** Tutoring sessions were short and nowhere near filling the context window, so the team favored the cache:

```python
{"type": "clear_thinking_20251015", "keep": "all"}
```

Here `"all"` stands as a bare string and is not nested in an object. It retains each thinking block and maximizes cache hits.